**Updating a Console agent from files without duplicating it**

To manage an agent from the Claude Console as files, you need a lockfile that already knows about it. Without one, `ant apply` (`ant` CLI 1.30.0 or later) creates another agent from your file, because anything missing from `claude-lock.json` is outside its control and can't be adopted. Agents made with `ant beta:agents create` get duplicated the same way. The Console can hand you the agent together with a matching `claude-lock.json`, and applying that download updates the resources you built there. The download option is called **Export as code**.